**Q: My notebook for the Claude Cookbooks is getting long. I believe diagrams are allowed and that they're better embedded than linked. Have I got that right?**

You have. The cookbook-audit style guide in anthropics/claude-cookbooks says authors are free to include visuals to help break up long content, and it prefers inline images over linking to external content. The same passage gives latitude on the shape of the core sections, meaning the body of the notebook where features and concepts are taught. An author may include an architecture overview, show an entire project or build toward a larger one. These are offered as options that an author may wish to use, not as requirements.